# Choosing a role for an organization invite

Create Invite (`POST /v1/organizations/invites`, a beta organization endpoint of the Claude API) requires a `role` for the person being invited. Which values it accepts depends on the type of organization, so that is the first question to answer.

| Organization type | Accepted `role` values | Condition |
|---|---|---|
| Console and API organizations | `user`, `developer`, `billing`, `claude_code_user` | `admin` cannot be assigned through the API |
| Claude Enterprise organizations | `user`, `managed` | `managed` requires the `write:rbac_groups` scope in addition to `write:members` |

**Is the person meant to be an admin of a Console or API organization?** Create Invite cannot grant that role. The choice is limited to the four values in the first row.

**Is the organization on Claude Enterprise?** Pick `user` or `managed`. Values such as `developer` and `billing` belong to the other organization types. Before sending `managed`, confirm that both scopes are in place.

**Should the person join RBAC (role-based access control) groups too?** Add the optional `rbac_group_ids` array, which holds at most 100 group IDs that are assigned once the invite is accepted. Only a Claude Enterprise organization with RBAC groups may send a non-empty array, and the key must carry `write:rbac_groups`.

The response is not a guide to valid input. The `role` on a returned `BetaOrganizationInvite` has the type `BetaOrganizationRole`, with nine values: `admin`, `billing`, `claude_code_user`, `developer`, `managed`, `membership_admin`, `owner`, `primary_owner` and `user`. The request accepts only five of these, and `admin`, `membership_admin`, `owner` and `primary_owner` are not among them.